**Where a session's tools start, and what the session is called**

Built-in tools of a Managed Agents session (beta) on Amazon Bedrock begin in one sandbox directory, which the session object reports as an absolute path. If the Create Session request leaves the path out, sends null or sends an empty string, it is `/mnt/workspace`. The field to read is `working_directory`. A session can also carry a label meant for people, such as "Claim 2291". That label is returned as `title`, with null in its place until one is set.